**What happens when `managed-mcp.json` cannot be read whole**

An enterprise `managed-mcp.json` that exists but is not fully readable is not treated by Claude Code as a file with no servers. The sec-default mod refuses the tool registrations in question from `user`-tier plugins, the ones a person installs, for as long as the condition lasts. Those plugins continue to load and to set unpinned values, because just `tool.register`, `tool.list` and `tool.offer` look at the condition. Warnings are different: one about a server that loads is not a failure, and a server dropped with a warning remains named. The policy read records the condition as `managedMcpServersUnreadable`.